**`user.interrupt` and server-closed calls in Managed Agents async tools**

A `user.interrupt` ends all scripts on the threads it reaches in a Claude Managed Agents session with async tools. Whenever the server ends a script, whether at an interrupt or because the agent ended it, the script's open calls are closed. Removing a tool from the primary thread's agent also closes a call waiting on that tool, though its script continues. For each closed call the server writes an error result, which for a custom tool is a `user.custom_tool_result` that your client never sent. An answer you send afterward is ignored.